Dreams in Claude Managed Agents are billed at standard API token rates for the model you select. A dream, a research preview feature, is an asynchronous job that reads a memory store and past session transcripts and writes a new, reorganized memory store. The `model` argument at creation decides which rates apply. In this Python SDK example, the Claude Opus 5.6 token rates are used:

```python
dream = client.beta.dreams.create(
    inputs=[
        {"type": "memory_store", "memory_store_id": store_id},
        {"type": "sessions", "session_ids": [session_a, session_b]},
    ],
    model="claude-opus-5-6",
    instructions="Focus on coding-style preferences; ignore one-off debugging notes.",
)
```